An operations analyst at a shipping company is used to feeding AI one small instruction at a time, and he wonders whether he still has to. Anthropic said in July 2026 that Claude Fable 5 needs far fewer of those intermediate prompts, so complete jobs can be delegated in Claude Cowork, its agentic AI system for knowledge work. If the outcome is what matters, he describes the goal and lets Claude do the rest. Anthropic's reasoning is that a step-by-step prompt can limit Claude Fable 5 to the steps he thought of, while a goal gives it room to find a better path.

One exception applies to his monthly on-time delivery figure. When the process itself matters, such as a metric that has to be calculated the exact same way each time, he should still write out the steps himself.